An inventory tool for a board-game café downloads shelf photos in Python and wants Claude Opus 5.6 to say what each one shows. The developer prefers to fetch the file in her own code and place it directly in the request.

The Messages API takes an image block with a `base64` source. It states the `media_type`, carries the encoded string in `data`, and shares the `user` message's `content` array with a text block:

```python
import anthropic
import base64
import httpx2

image_url = "https://platform.claude.com/docs/images/vision-example.jpg"
image_data = base64.standard_b64encode(httpx2.get(image_url).content).decode("utf-8")

message = anthropic.Anthropic().messages.create(
    model="claude-opus-5-6",
    max_tokens=1024,
    messages=[{"role": "user", "content": [
        {"type": "image", "source": {"type": "base64", "media_type": "image/jpeg", "data": image_data}},
        {"type": "text", "text": "What is in the above image?"},
    ]}],
)
```

Besides `image/jpeg`, the supported media types are `image/png`, `image/gif` and `image/webp`.